Picture two teams building retrieval for Claude applications: one searches case law, the other searches earnings material. Both want text embeddings suited to their field, and more domain-specific training data generally produces better in-domain embeddings. If they use Voyage AI as their provider, the team working on legal tasks should pick the domain-specific model `voyage-law-2`, while the team handling finance-related tasks should pick `voyage-finance-2`.